Priya coordinates volunteers for a food bank. Her AI application drafts good reminder messages and proposes shift times, but she still has to paste every message and type every event into the calendar by hand. She asks a developer friend whether the assistant could do the work itself.

The feature her friend needs is tools, one of the building blocks of a Model Context Protocol (MCP) server. A tool is a function that the model calls, based on the user's request, and that the MCP server runs. Tools can change things: they can write to databases, call external APIs, modify files, or trigger other logic. Searching flights, sending messages and creating calendar events are typical examples.

With a message tool and a calendar tool exposed by a server, Priya makes a request, the model calls the fitting tool, and the server carries it out.